The `cache_miss_reason` object in Claude API cache diagnostics is not a full list of the differences between two requests. It reports the earliest divergence only, and any later ones might be hidden behind it. The reported cause should be fixed first and the conversation run again with diagnostics still enabled. A different `type` may appear afterward; for example, `messages_changed` is reported only when model, system and tools all match, so it cannot surface while one of those still differs.